Every request from an airline's crew-handbook Q&A tool begins with the same 100,000-token handbook, and the developer has considered trimming chapters by hand to save money on Claude Opus 4.5. Prompt caching fits better: repeated content is billed as a cache write, then at a lower cache-read rate when reused.

| Claude Opus 4.5 | Per million tokens | For 100,000 tokens |
| :-- | :-- | :-- |
| Base input | $5 | $0.50 |
| 5-minute cache write | $6.25 | $0.625 |
| 1-hour cache write | $10 | $1.00 |
| Cache read | $0.50 | $0.05 |

Both kinds of write cost more than plain input, and the 1-hour write costs double. A read costs 10% of the base input price on this model.

That percentage varies by model. Claude Opus 4.5 is deprecated and retires on January 22, 2027, and on its recommended replacement, Claude Opus 5.6, cache reads cost 5% of base input.